Some customers of a voicemail-transcription service send recordings that contain protected health information (PHI), and most don't. The team wants to offer its customers stronger protections while keeping PHI out of that program, and its first idea is a flag on each request.

On Claude Platform, a company offering Enterprise Frontier Safeguards (EFS) to its customers keeps PHI out of EFS by using two organizations for customer traffic:

- **Current organization:** It goes on carrying the traffic with PHI, and it doesn't get EFS.
- **Second organization:** It carries the traffic without PHI.

The order of work matters in the second organization. The team accepts the terms first, and after that it sets up EFS and onboards customers there. Requests that include PHI are not moved over; they keep flowing through the organization the service already uses.